Members of a Slack group DM that includes Claude may see it reply even though nobody typed @Claude. Every top-level message posted in that group DM is read by Claude, and a mention is not required for it to answer. Anthropic described this behavior for Claude Tag, its way of adding Claude to Slack conversations, when it announced group DM support in the changelog on October 2, 2026.